A developer building an event-registration agent has two kinds of work. Sometimes the agent fills a familiar sign-up form, and sometimes it hunts through an unfamiliar venue site. He wants to know where grouping actions is sensible.

Anthropic's May 13, 2026 guidance on `computer_batch` and `browser_batch`, experimental tools that execute a list of sub-actions in one tool call, draws the line at dependence. It recommends them when sub-actions are self-contained and don't depend on each other's visual outcomes. Its examples are filling multiple fields in a form, chaining keyboard shortcuts, and scrolling and clicking a known target.

Anthropic would avoid them in exploratory navigation, in error-recovery sequences, and in any workflow where "if action 1 fails I need to re-plan" is a real state, because later actions would run on stale assumptions. The sign-up form suits batching, and the unfamiliar venue site calls for the standard tools.